During testing of a recruiting agency's Electron interview app, Aisha notices that the first Zoom call goes smoothly but the app seems to carry leftovers from it after being closed and reopened. She asks the developers what the code does when a call ends.

The Zoom plugin for Claude, a partner-built plugin in anthropics/knowledge-work-plugins, addresses this in its Electron Meeting SDK lifecycle guidance: "Cleanup prevents stale state and callback leaks on app relaunch." The recommended sequence has the app subscribe callbacks after it joins or starts a meeting, and it ends with a seventh step, leaving the meeting and releasing SDK resources cleanly. In the plugin's sequence diagram, `leaveMeeting` and cleanup appear as two separate entries, in that order. The developers should therefore check that cleanup actually follows `leaveMeeting` in their code.